Before removing an RBAC Group's Claude Code managed settings through the API, an administrator has to pick the right credential. The delete endpoint of the Claude Code Managed Settings API (in beta, Claude Enterprise organizations only) accepts an Admin API key that meets two conditions: it is issued at the organization level, and it holds a particular write scope. The name of that scope is `write:claude_code_managed_settings`.